Broken sessions together with a launcher mismatch in `/status` can mean that your organization's launcher script is filtering the environment before it starts Claude Code. Per-session authentication tokens travel as inherited variables, as do the model and provider selection and the variable that names the launcher, so rebuilding the environment from an allow list breaks the session. The script may put new variables in, for example injected credentials, as long as everything it inherited still reaches `exec`. That pass-through rule binds every `CLAUDE_CODE_PROCESS_WRAPPER` launcher. The variable needs v2.1.208 or later, and Windows ignores it.